**Limiting linked GitHub accounts in Claude Code on the web**

Claude Code on the web gained an account-linking control that Anthropic announced on December 1, 2026. Owners on Team and Enterprise plans can choose which GitHub organizations and which personal GitHub accounts can be linked to their Claude organization. With the control in use, only the accounts that an Owner allows get linked for Claude Code on the web. The announcement names the Owner role and those two plans.